A K number, a DEN number and a product code identify three FDA documents that a device protocol can cite: the predicate device's 510(k) Summary, the De Novo Classification Order and the FDA device classification, in that order. Class II Special Controls Guidance for the device type is a fourth. Claude cites these only if the study intervention is a device, placing them under the device-specific references category of Anthropic's clinical-trial-protocol skill in the anthropics/healthcare GitHub repository.